Meilin, a technical writer, asks Claude Code to correct a date on a page it published earlier. The approval prompt contains a line she hasn't noticed before, and she hesitates, unsure what will happen to her local copy:

```text
Also makes 1 edit to that file on disk.
```

The page is a Claude Code artifact, a live web page published from her session to a private URL on claude.ai. A sentence like this in a publish prompt means Claude is changing the artifact's file and publishing it in a single step. Approving therefore covers two actions, which happen in a fixed order: Claude Code publishes the page first, then writes the change to her file. If Meilin is happy for both the online page and the file on disk to get the new date, she approves the prompt.